Lucia, a graduate student in history, created her Anthropic API key in the Claude Console without any trouble, pasted it into her script for summarizing archive transcripts, and watched her requests fail. She suspects she copied the key wrong and is ready to make another one.

A likely cause is missing credit. The Claude Console lets a user create a key with no credit on the account, so a successfully created key doesn't prove that requests will work. They fail until credit is added. Lucia should open the Billing page in the Console, and if it shows no credit, add some there. A paid Claude plan doesn't necessarily cover this, because API use is billed separately; only Max, Ultra, and Team plans are named as including monthly API credits, claimed by linking a Console organization.